An online retailer's data engineer, Mei, wants Claude to answer questions that touch three places: code on GitHub, infrastructure on AWS, and an orders database. Her workaround so far is one sprawling file of hand-written helper functions for all three, and it gets harder to follow each month.

The Model Context Protocol (MCP) organizes this by service. MCP is a communication layer that supplies Claude with context and tools, and each MCP Server acts as an interface to an outside service such as GitHub, AWS, or a database. The server is a wrapper around that service, and it provides pre-built tools that Claude can use. Mei's own server becomes the MCP Client and connects to an MCP Server for each service. The tools come already implemented, so she stops writing helper functions for the operations those servers cover.